A shell script on a brewery's build server has to pull the list of Claude users, and no SDK is installed on that machine. The developer must write the HTTP headers by hand.

A cURL request to the Claude Enterprise (claude.ai) user management endpoints of the Admin API carries two headers. The Enterprise Admin API key goes in `x-api-key`, and the API version goes in `anthropic-version`:

```bash
curl "https://api.anthropic.com/v1/organizations/users" \
  -H "x-api-key: $ANTHROPIC_API_KEY" \
  -H "anthropic-version: $API_VERSION"
```

Here `ANTHROPIC_API_KEY` holds the key, and `API_VERSION` is the script's own variable for the API version string. Listing members is a member `GET`, so a key with `read:members` fits. Where the SDK or the `ant` CLI is available, it sends the key and the `anthropic-version` header automatically.